**Compaction, thread and tool error codes with status 400**

The `compaction_`, `thread_` and tool-related codes below are among those that the beta Claude Messages API returns with HTTP status 400 in `error.details.error_code`. The compaction codes are `compaction_block_ambiguous`, `compaction_block_misplaced`, `compaction_content_mismatch`, `compaction_incomplete_turn`, `compaction_nothing_to_summarize`, `compaction_signature_invalid`, `compaction_too_many_tool_references` and `compaction_tool_changes_mismatch`. Thread codes are `thread_already_continued`, `thread_continue_in_flight`, `thread_fingerprint_mismatch` and `thread_unsupported_request`. For tools there are `available_tools_limit_exceeded`, `tool_name_conflict` and `tool_reference_unresolved`.